# Comparing the Control Surfaces of the Zoom Video SDK UI Toolkit

The Zoom Video SDK UI Toolkit, a prebuilt web video interface, is controlled through session methods, event listeners, component methods and a list of feature names. The `ui-toolkit/web` skill in the partner-built Zoom plugin (anthropics/knowledge-work-plugins) lists them, and they differ in the arguments they accept.

| Group | Names | Argument |
|---|---|---|
| Core methods | `joinSession` | `container, config` |
| Core methods | `closeSession` | `container` |
| Event listeners | `onSessionJoined`, `onSessionClosed`, `offSessionJoined`, `offSessionClosed` | `callback` |
| Component methods | `showChatComponent`, `hideChatComponent`, `showUsersComponent`, `hideUsersComponent`, `showControlsComponent`, `hideControlsComponent`, `showSettingsComponent`, `hideSettingsComponent` | `container` |
| Component methods | `hideAllComponents` | none |

Pairing runs through most of the table. Every `on` listener has an `off` counterpart, and each of the four components (chat, users, controls, settings) has one show method and one hide method. `hideAllComponents()` is the exception, with no argument at all.

```javascript
uitoolkit.joinSession(container, config);
uitoolkit.onSessionJoined(callback);
uitoolkit.showChatComponent(container);
uitoolkit.hideAllComponents();
uitoolkit.closeSession(container);
```

Features are names, whereas the entries above are calls. The skill lists nine. Media is covered by `video` (layout plus sending and receiving video), `audio` (audio button plus sending and receiving audio) and `share` (screen sharing). `chat` gives in-session messaging, `users` the participant list, and `settings` device selection and virtual background. `preview` shows camera and microphone before joining, `leave` adds the leave/end session button, and `recording` provides cloud recording on a paid plan.